**For `--assignee-object-id` in the Claude CMEK role assignment, I put in Anthropic's client ID. That's the right value, isn't it?**

It isn't the one to use. The client ID, `8635ae1a-3e5d-44e8-a4ed-e0f614466f87`, is the input for creating Anthropic's service principal in your Entra tenant. The role assignment for a customer-managed encryption key (CMEK) in Azure Key Vault needs the `id` field that the creation command returns:

```bash
az ad sp create --id 8635ae1a-3e5d-44e8-a4ed-e0f614466f87

# If that fails with "already exists":
az ad sp show --id 8635ae1a-3e5d-44e8-a4ed-e0f614466f87 --query id -o tsv
```

Pass that `id` as `<sp-object-id>` and declare the principal type next to it. `VAULT_ID` holds the vault's resource ID:

```bash
VAULT_ID=$(az keyvault show --name <your-vault-name> --query id -o tsv)

az role assignment create \
  --role "Key Vault Crypto Service Encryption User" \
  --assignee-object-id <sp-object-id> \
  --assignee-principal-type ServicePrincipal \
  --scope "${VAULT_ID}/keys/<your-key-name>"
```